Six headings carry an Architecture Decision Record (ADR) from the situation to the work that follows. The situation and the forces at play come first, under Context, and the proposed change goes under Decision. Options Considered is third. Key trade-offs between the options, clearly reasoned, fill Trade-off Analysis, ahead of Consequences. Last is Action Items, a numbered checklist:

```markdown
## Action Items
1. [ ] [Implementation step]
2. [ ] [Follow-up]
```

This ordering is the template of the `/architecture` skill in the Engineering plugin, which Anthropic publishes in the anthropics/knowledge-work-plugins repository on GitHub.